When the folder that receives a plant's exported files stops getting newer, someone has to be called, and a specification with an empty owner line identifies nobody. To prevent that gap, a role such as "your ERP administrator" is written in as the owner, and this holds even if the individual's identity is not known. The Claude for Manufacturing plugin gives Claude this instruction in its `custom-connector` skill, where it applies to the export request for Tier 7 of the access ladder, the scheduled export contract.